`tools=build_tools(user)` stands for any code that gives each user a different tool set in a Claude API request. With prompt caching, this pattern means nothing caches across users. Tools render at position 0 of the prompt, ahead of `system` and `messages`, and caching is a prefix match, so a difference in the tool list affects all that follows.

```python
tools = build_tools(user)  # set varies per user: no cross-user caching
```